A hotel group's review-reply writer is scored by a statistics script that prints lines such as "0.81, between 0.75 and 0.87, on 120 cases". The developer is converting this output for an eval report and considers squeezing the whole line into one text field.

Claude Platform's hillclimb state schema (v2) has a structured shape for it, called `SplitScore`. The number `score` is the core. Three optional numeric fields accompany it: `ci_lo` and `ci_hi` for the ends of the confidence interval, and `n` for the count. An optional boolean, `significant`, records whether the score differs from the baseline. The printed line becomes:

```json
{ "score": 0.81, "ci_lo": 0.75, "ci_hi": 0.87, "n": 120, "significant": true }
```

For an early run with no interval yet, `{ "score": 0.81 }` is enough. If `significant` is false, the report greys out the score and adds a "within noise" badge.